The `computer_20251124` tool, paired with the `computer-use-2025-11-24` beta header, gives Claude Fable 5.1 computer use. The same declaration sent to Claude Fable 5.2 or Claude Mythos 5.2 returns a 400 `invalid_request_error` on all platforms other than Amazon Bedrock. Integrations built on the earlier tool should migrate to the `computer_toolset_20260801` toolset, which Claude Fable 5.1, Claude Fable 5.2, and Claude Mythos 5.2 all accept.